**My analysis depends on a Python package that isn't among the libraries in Claude's code execution container. Can I have Claude fetch it at the start of the run?**

You can't. The container behind the Claude API's code execution tool is fully sandboxed and has no internet access, so no packages beyond the pre-installed ones can be installed at runtime. The shell access that Claude gets through `bash_code_execution` doesn't change this, because those commands run in the same offline container. Check whether the task fits what ships with the Python 3.11 environment: pandas, numpy, scipy, scikit-learn and statsmodels for data science, matplotlib and seaborn for charts, sympy and mpmath for math, plus file-processing libraries such as openpyxl and pypdf.